Nobody at a hotel group keeps a single list of where Claude runs. The developer of its guest messaging assistant needs one, because he is completing the Enterprise Frontier Safeguards (EFS, in beta) application in Anthropic's Verification Portal.

From the cloud admins he collects the IDs of the company's other Claude organizations, AWS accounts, Google Cloud projects and Azure subscriptions that use Claude. For Google Cloud, the application wants project numbers.

From the product team he collects three things: whether people outside the company use a product built on Claude, whether those people can prompt the model, and a link to the product with a short description. Guests do use the messaging assistant, so he records that, notes whether they can prompt the model, and attaches the link and description. Most of these answers come from other teams, so he asks for them early.